**The always-on figure**

Always-on, in the output of `claude plugin details`, is the token count that a Claude Code plugin adds to every session where it is enabled, whether or not anything runs. It comes from the names of the plugin's skills, agents and commands, together with their `description` and `when_to_use` frontmatter.

```text
Always-on:   ~146 tok   added to every session
```

The line above is from an example plugin named `formatter`. Because every user of the plugin carries this cost, it is the number for an author to reduce.